Multi-step command sequences, effective testing of commands, good practice in documenting commands, and publishing and distribution are four topics shown as still under way in guidance on Claude Code slash commands. Their labels are advanced workflows, testing strategies, documentation patterns and marketplace considerations. All four sit under "Remaining enhancements (in progress)" in the README of the plugin-dev command-development skill in anthropics/claude-plugins-official.